**Ways to combine skills with MCP servers?**

Anthropic's April 22, 2026 post "Building agents that reach production systems with MCP" names two general patterns. The first is bundling: package skills and MCP servers together as a plugin for Claude, so they ship in one distribution. The second is distributing skills from an MCP server, where the provider of a server publishes a skill alongside it so the agent receives both the capabilities and guidance on using them. In both cases MCP (Model Context Protocol) supplies access to external tools and data, and the skills supply the procedural knowledge of how to use them.